**Q: Brevo plugin for Claude: it only reads data, right? No writing?**

No, it also creates content. With the Brevo plugin from the Claude marketplace, Claude can generate HTML email templates, draft email campaigns and draft SMS campaigns. The listing says these are saved directly to your Brevo account, where you review them before sending. The three tools with "create" in their names line up with those outputs: `templates_create_smtp_template`, `email_campaign_management_create_email_campaign` and `sms_campaigns_create_sms_campaign`. There are limits on the writing side too: the listing states that Claude will never send or schedule email campaigns and will never delete anything on your behalf.